**How does Claude's reasoning get into the prompt cache at all?**

*I'm new to tool use with thinking enabled. I can't work out which setting caches the thinking blocks.*

You can't mark a thinking block directly: thinking blocks, which hold Claude's reasoning, don't take `cache_control`. They get cached indirectly instead. When Claude calls a tool, your next API call sends the tool result and passes the earlier thinking blocks back to continue the conversation. Those blocks are then cached as part of that request's content.

This behavior occurs even when the request has no explicit `cache_control` markers. Note one consequence for accounting: when thinking blocks are later read from the cache, they count as input tokens in your usage metrics.